**Timeline: from a denial to a promoted rule in openshell-policy**

In the Discover phase of the openshell-policy reference (anthropics/claude-quickstarts), a Claude Managed Agents agent in staging can propose new network rules for its NVIDIA OpenShell sandbox. The sequence below shows where findings from OpenShell 0.1.2 apply.

**Session start.** The six worker routes in `base.yaml` proved sufficient for a session with no skills or memory store. The gateway's ports cannot be reached from inside the sandbox.

**Denial.** A request the policy forbids fails quickly as `curl: (7)`. There is no 403 response and no hang.

**Proposal.** The agent needs the API of `policy.local`. Under the docker driver the supervisor puts `/etc/openshell/skills/policy_advisor.md` in its own root filesystem instead of the workload's, and without that guide the agent located `policy.local` but would not guess how to call it. The image therefore ships 0.1.2's guide in `sandbox/openshell-skills/`, to be updated along with OpenShell.

**Proof.** `grow` proves the candidate policy against the ceiling, the signed maximum for that kind of agent. Rules sent by the gateway contain `port` and `ports` together. The prover sees no unambiguous port and returns `unsupported` for every candidate, which would leave all proposals for a person. The `agentpolicy` tool emits a single form and refuses a rule whose two fields disagree.

**Promotion and removal.** `promote` and `shrink` turn observed use into a diff that a person merges.

**Planned upstream.** OpenShell's RFC 0002, "Agent-Driven Policy Management", plans equivalents, and the architecture document says to prefer each as it ships. The organization ceiling and `trusted_agent_within_ceiling` approval mode would replace the ceiling proof in `grow` and approving through the gateway API. `ephemeral_lease` durability would take over part of `shrink`, the automatic expiry of session grants, and `promoted_policy_artifact` would replace `promote`'s write path.